**"View effective role" is missing for some people on our Members page. Bug?**

No, that's expected. In Claude Enterprise, "View effective role" works out the combined capabilities, admin permissions, and connectors a member gets from custom roles. It shows up only when two conditions hold: the member's role is set to "Custom," and the member has at least one custom role assigned through a group.

Someone with a built-in role (User, Admin, Owner, or Primary Owner) takes their permissions straight from that role, so Claude has nothing to compute and the menu item is absent. The same goes for a member set to "Custom" whose groups have no custom role assigned.